**Matching on the whole error string will miss cases**

Code that compares a Claude API error message for exact equality is a poor way to catch a thinking block rejected after an edit to the conversation, for example on Claude Mythos 5.2. The message grows by one sentence naming the beta header when that header was absent, and it may gain a sentence pointing to the first changed message. The part beneath those extras reads:

```
messages.N.content.M: Invalid `signature` in `thinking` block. The block is bound to a different conversation. Remove the block, or set `thinking.block_binding.prefix_mismatch_behavior` to "drop_block".
```

That text identifies the 400 from the history-editing check.